**`open(..., "rb")`: loading a PDF for Claude on Amazon Bedrock**

Python's `open` call with the `"rb"` mode reads a file as binary data, and it is the first step in sending a PDF to Claude on Amazon Bedrock. The code below loads `earth.pdf` and stores its contents in `file_bytes`, the variable that later goes into the `"document"` object of the user message.

```python
with open("./earth.pdf", "rb") as f:
    file_bytes = f.read()
```